An agent that makes many tool calls through the Claude API carries each `tool_result` forward into the input of later turns, and all of them take up space in the context window. Older results can be cleared out of that context in agentic workflows. The strategy for doing so is called tool result clearing, and it is provided by context editing, a Claude Platform feature aimed at more specialized needs than server-side compaction.